**Q: Conductor's Claude plugin is purely for reading brand metrics, isn't it? I assumed that it had nothing for briefs or drafts.**

That assumption is mistaken. Alongside its brand and search insight tools, the Conductor MCP (Model Context Protocol) server listed in the Claude marketplace includes tools for content work. The three content brief tools are `create_content_brief`, `get_content_brief_insights` and `update_content_brief_insights`. For drafts, the listing names `generate_draft_content`, `get_draft`, `list_drafts` and `update_draft_content`. It also includes `get_content_score` and `update_comparison_pages`. Conductor's written description in the listing concentrates on metrics for visibility, sentiment and rankings, and these content tools appear by name only in the tool list.